**We're planning flow cytometry and some DNA sequencing. Where does that fit in the protocol template of Anthropic's clinical-trial-protocol skill, and what detail does it want?**

Section 8.2, Safety and Other Assessments, has an item for special assays or procedures required. Its examples are immunology assays, pharmacokinetic studies, flow cytometry assays, microarray and DNA sequencing. For research laboratory assays, the template in the anthropics/healthcare repository asks for the specific assays plus the estimated volume and type of specimen needed for each test. If several laboratories are involved, say which assays each one performs. Special instructions for preparing, handling, storing and shipping specimens get a brief explanation in the protocol, with the detailed discussion placed in the study's MOP.